"Plan a great offsite" is the full text of one test for an event-planning agent on the Claude API, and the grader silently expects a file called `agenda.md`. Another test lists fourteen numbered steps, down to which venue to pick.

Both fail the eval audit check for unambiguous success criteria, which asks whether two independent domain experts, shown the same output, would agree on pass vs fail. Criteria such as "write a good summary" admit reasonable disagreement, so scores reflect grader opinion as much as model capability. The first test is also under-specified: a required output, filename or format is left unstated. The second is over-specified: the prompt is a step-by-step recipe that leaves the model nothing to decide. The developer rewrites both tests to state the budget, headcount and filename, and leaves the venue and schedule choices to the agent.